The `jq` filter `.max_tokens = 0 | del(.stream)` converts a saved Claude Messages API request into a keep-alive request that refreshes the 5-minute prompt cache. It zeroes the output limit and deletes `stream`, since a `max_tokens: 0` request cannot stream. Here the previous body is stored in `last_request.json` and piped to cURL:

```bash
jq '.max_tokens = 0 | del(.stream)' last_request.json | \
  curl https://api.anthropic.com/v1/messages \
    -H "x-api-key: $ANTHROPIC_API_KEY" \
    -H "anthropic-version: 2026-10-21" \
    -H "content-type: application/json" \
    --data-binary @-
```

Add every other header that the original call sent, including `anthropic-beta` if it had one.